**Q: I'm setting up the swift-lsp plugin for Claude Code and I assume I'll have to hunt down the language server as its own download after I install Swift. Is that how it works?**

No separate download is needed. SourceKit-LSP, the Swift language server that the swift-lsp plugin provides for Claude Code, is included with the Swift toolchain. Installing Swift is how you get it: on macOS through Xcode from the App Store or `brew install swift`, and on Linux through the download at swift.org.

After the installation, the `sourcekit-lsp` command should be available in your PATH, the list of directories that your shell searches for commands.